A public client is the Sign in with Claude (beta) client type for a desktop, mobile, or CLI app that has no back end, meaning no server that the developer runs. It sends no credential. For that reason, a public client skips the client authentication step when its OAuth app is set up in the Claude Console.